**Q: Which files from oncall-kit actually need to go into our repo?**

Copy them into the repository your on-call channel will read, usually the team or infra repo. Anthropic's On-Call Kit needs these:

- the whole rules block from `CLAUDE.md`, merged verbatim into your repo's own `CLAUDE.md`
- `skills/`, the markdown instruction files for oncall-setup, triage, handoff and optionally weather
- `templates/`
- `eval/replay.md`
- `ONBOARD.md`
- the kit's `README.md`, because the oncall-setup skill reads it by name

Two directories are optional. `test-fixtures/` holds the demo and regression test, and `hooks/` is for plugin installs only. The remaining working files are generated by setup, so you don't copy them.